Deploying agentic AI in a regulated sector such as finance, healthcare or government means also meeting the specific requirements of that sector. One security approach is said to align with current regulations and enhance them, and the bodies overseeing those regulations are expected, as a likely rather than certain outcome, to adopt it and fold it into the requirements already in place. That approach is Zero Trust, and both the claim and the prediction come from Anthropic's guide "Zero Trust for AI Agents."